A release manager for a localization assistant has four tickets to order: three repairs to how chat history is rebuilt, and one switch deciding how production reacts to mismatched reasoning. The switch looks smallest, so it is tempting to ship it first.

It goes last. The assistant uses Claude Mythos 5.2 on the Claude API, where preserved thinking rejects `thinking` blocks whose preceding `system` prompt, `tools` or messages were edited. Each cause gets its own diff and its own measurement on a slice of captured conversations that is replayed.

The production `prefix_mismatch_behavior` change is a separate final diff. It is applied only with explicit approval and only after the slice shows zero new drops for every cause that was fixed. The value is `"error"` or, as a stopgap, `"drop_block"`, and never `"error"` while a measured cause remains unfixed.